Keeping the workspace ID out of your Python code is possible with both beta platform clients of the Anthropic Python SDK, because each can take it from the environment. The variable name depends on the platform. On Claude Platform on AWS, where the client is `AnthropicAWS`, set `ANTHROPIC_AWS_WORKSPACE_ID`. On Claude Models on Google Cloud (Anthropic managed), where the client is `AnthropicGoogleCloud`, set `ANTHROPIC_GOOGLE_CLOUD_WORKSPACE_ID`. To supply the value in code instead, pass it to either constructor as `workspace_id`.

```bash
# For AnthropicAWS
export ANTHROPIC_AWS_WORKSPACE_ID="your-workspace-id"

# For AnthropicGoogleCloud
export ANTHROPIC_GOOGLE_CLOUD_WORKSPACE_ID="your-workspace-id"
```